**Request cleanup by starting model for Claude Sonnet 5.6**

Request cleanup for Claude Sonnet 5.6 comes in two tiers. The first is removing sampling parameters such as `temperature`, and it applies to Messages API code from Claude Sonnet 4.6, Claude Sonnet 4.5, Claude Sonnet 4, and Claude Haiku 4.5. The second tier covers only Claude Sonnet 4.5, Claude Sonnet 4, and Claude Haiku 4.5. Those three also replace assistant prefills, remove beta headers that Claude Sonnet 5.6 doesn't need, such as `interleaved-thinking-2025-05-14`, and check how they parse tool input.